The /signature-request skill in Anthropic's Legal Productivity Plugin opens its tips with advice to check entity names carefully. Its stated reason is that "The most common signing error is incorrect legal entity names." The skill prepares documents for e-signature, and its pre-signature checklist also includes an item confirming that signature blocks carry the correct legal entity names.